**Whose identity ends up in the Idira SWA token file, my app's or the helper's? And how can I be sure I guessed the ID right?**

The helper's. In the file-based setup for the Claude API, Secure Workload Access (SWA) identifies spiffe-helper itself, the tool that fetches the JWT-SVID identity token and writes it to the file. When you fill in the node group's SPIFFE ID template for your Claude federation rule, use values for the place where spiffe-helper runs. On Kubernetes, those are your pod's namespace and its Kubernetes service account.

To verify, finish setting the workload's environment variables, such as `ANTHROPIC_FEDERATION_RULE_ID` and `ANTHROPIC_IDENTITY_TOKEN_FILE`, and then check the token's claims to confirm the ID.